**Q: I've got a few different questions from my team: tokens for one agent session, one workspace, one Slack channel. Can Claude's usage API narrow down to those?**

Each has a filter on the Claude API's beta `GET /v1/organizations/analytics/usage` endpoint, and each filter takes up to 100 items:

- `session_ids[]` selects Claude Managed Agents sessions by tagged session ID (`sesn_...`).
- `workspace_ids[]` selects workspaces by tagged ID (`wrkspc_...`).
- `slack_channel_ids[]` selects usage originating from specific Slack channels.
- `user_profile_ids[]` selects user profiles by tagged ID (`uprof_...`).

For per-item values, group by the matching dimension: `session_id`, `workspace_id`, `slack_channel_id` or `user_profile_id`.

```
GET /v1/organizations/analytics/usage?starting_at=2026-03-01T00:00:00Z&workspace_ids[]=wrkspc_...&group_by[]=workspace_id
```

You need a `read:analytics` key or an Admin API key. Organizations with HIPAA readiness enabled receive a 400 error.